Six operations cover the management of a Zoom Room's device profiles in the Zoom API. Listing profiles is `getRoomProfiles`, creating one is `createRoomDeviceProfile`, and getting device information is `getRoomDevices`. For one profile, `getRoomProfile` fetches it, `updateDeviceProfile` edits it and `deleteRoomProfile` removes it. The partner-built Zoom plugin's Rooms reference in anthropics/knowledge-work-plugins places every one of them under `/rooms/{roomId}/device_profiles`, relative to `https://api.zoom.us/v2`.

```
GET, POST            /rooms/{roomId}/device_profiles
GET                  /rooms/{roomId}/device_profiles/devices
GET, PATCH, DELETE   /rooms/{roomId}/device_profiles/{deviceProfileId}
```